**Finding where signed content ends in a checkpoint**

Before verifying anything, code that handles a checkpoint from the beta Access Transparency transparency log (Compliance API) must separate what was signed from the signatures themselves. The signatures are the closing lines, one for every key that signed, each starting with an em dash (U+2014), naming the log's origin and ending in base64. The signed part, called the note body, runs from the first byte through the body's final newline. The marker between the two parts is a blank line.